**Q: I used to link my own Claude account in Slack and just talk to @Claude. Now it replies that the workspace "isn't set up for Claude Tag." Do I need to reconnect my account?**

The app you remember has been retired. That earlier per-user Claude in Slack app let each person connect their own Claude account to chat with @Claude, and it is no longer the way Claude works in Slack.

The reply you're seeing goes to anyone who mentions or messages @Claude in a workspace that no organization has connected to Claude Tag. Claude Tag is the current product: an admin sets it up once, and the team gets one Claude identity. It's available on Team and Enterprise plans, so ask your admin about connecting the workspace.